**Protecting conversations and settings before changing the Claude Desktop on 3P package**

Conversations and settings are worth saving before the installed package of Claude Desktop on third-party (3P) changes on a Windows device. The precaution is a per-user backup, made for everyone who uses the device rather than only for the administrator. That data can sit in two places, and each one is backed up wherever it is present:

* `C:\Users\<user>\AppData\Local\Claude-3p`
* `C:\Users\<user>\AppData\Local\Packages\Claude_pzs8sxrjxfjjc\LocalCache`